Copying a working request out of the browser's network tab gave a wine importer's developer 22 header lines for the customs-broker portal. The plan is to store them all so that Claude's requests look the same.

That list is too long for the Claude Tag API (beta, Claude Enterprise organizations only). A `bearer` credential in a Claude Tag Bundle carries its secret in `headers`, inside `auth`, and the list must have at least 1 and at most 16 entries. Each header's `name` can be up to 128 bytes, and each `value` up to 8,192 bytes. Breaking any of these limits, including with an empty list, returns `400` with no error code.

The developer should keep only the headers that the portal needs for authentication. Later updates that send `auth` replace the whole object, so they must include every header and its value.